**Setting Claude Code plugin policy from claude.ai**

Someone who holds an Owner role in a Claude organization can set Claude Code's plugin policy on claude.ai. At claude.ai/admin-settings/claude-code, reached through **Organization settings > Claude Code > Managed settings**, the Owner supplies the plugin keys in JSON form. The Owner role is a requirement for this route. Managed settings delivered to Claude Code in this manner are known as server-managed settings.